**Surely something throws if I use the wrong tier's image limits with Claude?**

*I hardcoded one set of limits in my rescaling code and figured a mismatch would show up in the logs.*

Nothing throws. The wrong limits produce the wrong resized dimensions, and every rescaled coordinate silently shifts.

Take a 1920x1080 image. A standard-resolution-tier model (edge limit 1568, token limit 1568) processes it at 1456x819. It fits the high-resolution tier (2576 and 4784) unchanged. Suppose you called a standard-tier model and Claude returned x = 728, the horizontal center. Dividing by 1456 gives 0.5. With high-resolution limits you would divide by 1920 and get about 0.38, a plausible-looking wrong answer.

Select the limits from the tier of the model you actually called, and recheck them whenever the model changes.